**Do only the support agents need a token to join a Zoom Cobrowse session, or do customers need one too?**

Both sides need one. The Cobrowse SDK authorization reference in the partner-built Zoom plugin, which lives in Anthropic's knowledge-work-plugins GitHub repository, describes JWT (JSON Web Token) authentication for Cobrowse sessions and states that customers and agents both require JWTs. The customer is the person sharing their browser, and the agent is the support staff member viewing the session. Neither party is exempt. The same reference also says where the tokens come from: they are generated server-side. Your backend therefore creates a JWT for the customer and a JWT for the agent, and browser code does not generate either one.